When calls to a Claude model get shorter while tokens still arrive at roughly the same rate, the model is producing fewer of them. Reducing effort, the Claude API setting for how many tokens the model spends, has this effect. The seconds are paid for with some capability. A developer hoping for a noticeably higher output speed should not expect it from a lower effort level, which cuts the token count and leaves the rate nearly unchanged.